**Catching an expired or reused Zoom code**

An authorization code that has expired (Zoom error 4733) or has been used before shows up during the token exchange as an `invalid_grant` error, and the response to it is to ask the user to authorize again. The exchange itself is a POST to `https://zoom.us/oauth/token` sending `grant_type: 'authorization_code'`, `code` and `redirect_uri`. Both steps appear in the `/callback` handler that the token-lifecycle guide of the partner-built Zoom plugin in anthropics/knowledge-work-plugins uses as its example; the check in its `catch` block reads:

```javascript
if (error.response?.data?.error === 'invalid_grant') {
  // Code expired (4733) or already used
  res.send('Authorization code expired. Please re-authorize.');
}
```